Match statistics and video notes for an amateur football league flow from a private server to Claude. Since the connection runs over infrastructure that the league's software team did not build, a developer wonders who answers for what gets sent through it.

The team does. With an MCP tunnel on Claude Platform, the research preview that links a workspace to private Model Context Protocol (MCP) servers, the organization is accountable for all content and traffic that transits its tunnel. It must also comply with applicable third-party acceptable-use policies, and Cloudflare's is among them; the tunnel transport runs on Cloudflare's network.

A further duty is adherence to Anthropic's deployment guidance for MCP tunnels. Anthropic's side of the shared responsibility model covers different ground: tunnel access control, validating the CA certificate before connecting, and limiting Claude's requests to tunnels that the organization owns.